**Q: Why bother spelling out "color tokens, typography, spacing, and voice" in the prompt? Can't Claude tell what a brand is?**

Without a list, Claude has to guess what counts as brand. When you ask Claude Cowork to build a brand skill such as /on-brand from a folder of your documents, naming the parts makes Claude read those sections of your docs first. A line like "The skill should enforce our color tokens, typography, spacing, and voice rules on any content or UI it generates" sets the coverage explicitly. It takes only a few words in the prompt, and it directs Claude to the portions of your guidelines that you want the skill to cover.